**Making sure every Enterprise submission gets reviewed**

A Claude Enterprise owner who expects to approve each skill or plugin should not assume the default does that. Where nobody picked a value, having Skill and plugin security scanning on, or having had "Share with organization" on, makes user submissions start out publishing without owner approval ("Open"). Remaining organizations begin with review, and earlier choices are preserved. To review everything, set Publishing to "Requires review" explicitly.